**Two sources of the comment loading failure**

The "comment that couldn't be loaded" message on claude.ai's Security posture page has more than one cause. In one, the page failed to load the comments for you; a reload can end it, and another member might load the page without it. In the other, a single stored comment cannot load. All of the organization's comments load together, so every member gets the message, a reload might not end it, and the page does not say which comment is responsible.